**Q: Since I signed up and pay through AWS, are Anthropic's terms even relevant to me on Claude Platform on AWS?**

Yes. Customers who use Claude through Claude Platform on AWS are subject to Anthropic's data use terms, published at anthropic.com/legal. Paying through AWS Marketplace doesn't remove that, because the data responsibilities are divided between the two companies.

Anthropic is the data processor for inference inputs and outputs, meaning what you send to a Claude model and what it returns. AWS processes billing and identity metadata under the marketplace model. Amazon Bedrock is arranged differently, with AWS acting as the inference data processor.